A museum audio-guide company writes its visitor backend in Java and its curator tools in Ruby. Both teams copied a Python prototype that fetched Claude's closing reply in one call, and both got stuck: the Java team found no matching method, and the Ruby team received many messages where they expected one.

Both results are how the beta SDK tool runner on Claude Platform is designed. The tool runner executes Claude's tool calls and keeps the conversation going. Java has no `until_done()` shortcut, so the code iterates the `BetaToolRunner` to exhaustion and keeps the last `BetaMessage`:

```java
BetaMessage finalMessage = null;
for (BetaMessage message : runner) {
    finalMessage = message;
}
```

Ruby does have a run-to-the-end method, but what it returns is every message:

```ruby
all_messages = runner.run_until_finished
```

The curator tools therefore need to handle a collection of messages, not a single final reply.